Automated checks built directly into deployment pipelines, taking over policy enforcement from periodic reviews, are what an organization should aim for as its AI governance matures. The place to begin is simpler: written policies and incident response procedures, which supply a baseline for later work. This progression from documentation to automated enforcement is set out by Anthropic in its guide "Zero Trust for AI agents."